# Questions and answers: observing calls made with the Anthropic Rust SDK

These answers apply to the `anthropic` crate, the public-beta Rust library for the Claude API.

**Why does the SDK print no logs?**
The crate logs through `tracing` and produces no output until your program adds a subscriber or a `log` logger.

**Where do retries show up?**
Look at the `anthropic::http` target at `info`. The delays between retries, like timeouts, run on tokio's timer through the `rt-tokio` Cargo feature. The `reqwest` feature enables `rt-tokio`, which also provides the methods that upload from or download to a file.

**Can I inspect headers?**
Set `anthropic::http` to `debug` to see each request and response with its headers. Apart from a few safe ones, request header values are redacted.

**How do I get a span for every API call?**
Enable the `opentelemetry-0_33` feature, which creates one OpenTelemetry span per call. A missing tracer provider is reported by the `anthropic` target at `debug`.

**Which warnings can the `anthropic` target raise?**
It uses `warn` for deprecated models and thinking settings, lists that end early, and refusal fallbacks that fail or have no state. Response fields that were invalid without failing the call appear at `info`.

**What helps with authentication problems?**
The `anthropic::credentials` target logs token refresh failures, credentials that hide others, and unknown settings in profiles.

**Can the SDK's `Timestamp` and `Date` values be used with my date-time crate?**
The `jiff-0_2` and `time-0_3` features add conversions between those two types and the types of jiff and time.